Each festival that signs up for an event-scheduling service gets a workspace of its own on Claude Platform on AWS. The developer wants a role per festival that can act freely there without touching another customer's workspace.

Per-customer workspace isolation uses an IAM policy with two statements:

```json
{
  "Version": "2012-10-17",
  "Statement": [
    {
      "Effect": "Allow",
      "Action": "aws-external-anthropic:*",
      "Resource": "arn:aws:aws-external-anthropic:us-west-2:123456789012:workspace/wrkspc_01AbCdEf23GhIj"
    },
    {
      "Effect": "Allow",
      "Action": "aws-external-anthropic:CallWithBearerToken",
      "Resource": "*"
    }
  ]
}
```

The first statement allows the platform's actions on one workspace ARN. The second lets the role authenticate with an API key, since `CallWithBearerToken` does not bind to a workspace ARN; it is omitted when the role uses SigV4 only. Neither statement grants `AssumeConsole`, the action for opening the Claude Console. It does not bind to a workspace ARN either, and a role limited to one workspace should not have it.